**The `managed-agents-2026-04-01` beta header**

`managed-agents-2026-04-01` is the standard beta header for Claude Managed Agents. Four features use it: `event_deltas` on per-thread streams, `initial_events` on session create, `model.effort` on an agent, and the optional version on agent update. In the Anthropic Python SDK the value is passed through the `betas` argument:

```python
import anthropic

client = anthropic.Anthropic()
agent = client.beta.agents.create(
    name="standards_researcher",
    model={"id": "claude-sonnet-5-5", "effort": "high"},
    betas=["managed-agents-2026-04-01"],
)
```